The working directory at launch decides where the agents in the Claude API's Python orchestration mode example operate. The script runs a lead agent that can delegate to parallel subagents, and all of them work in the folder from which it was started. For a repository review, that folder is the repository's root:

```bash
python orchestration_mode.py "Review this repository for flaky tests and propose fixes."
```

The agents' bash commands have no sandbox, so the chosen location has to be one that is safe to expose.